`google-reporting` is part of Flai Google, FlaiData's plugin in the Claude marketplace. It analyzes Google Analytics and Google Ads, compares how campaigns perform, and explains trends. It does this work through the connected tools, which are read-only. The listing describes it as follows: "Analyze Google Analytics and Google Ads, compare campaign performance, and explain trends using the connected read-only tools."